**Isn't total return enough for a portfolio review? Why have Claude run several other analyses?**

Return is one perspective of four. In Claude Academy's portfolio performance review workflow, each analysis that Claude performs answers its own question:

- Weighted returns, based on position sizes, show overall portfolio performance across different time horizons.
- Benchmark comparison, against the NASDAQ-100 in the example, reveals alpha generation, meaning performance beyond the benchmark.
- Earnings surprise analysis, which checks who beat or missed expectations last quarter, indicates execution quality.
- Valuation assessment, which compares forward P/E to its 5-year average, identifies potential rebalancing candidates.

A review limited to returns would leave out the last three, so the example Analyze prompt requests all four in a single message.